A bakery owner uploads a picture of her shop's croissant logo and asks for a Slack GIF. Her business partner uploads a colorful poster and writes, "make something like this." Both sent a picture, but they may want different things done with it.

Anthropic's slack-gif-creator skill, in the anthropics/skills repository, tells Claude to consider which of two uses a person intends when they upload an image. One is to use it directly, signaled by requests such as "animate this" or "split this into frames". The other is to use it as inspiration, signaled by a request such as "make something like this".

The skill loads the file with the PIL imaging library:

```python
from PIL import Image

uploaded = Image.open('file.png')
```

If the owner says "animate this", her logo is used directly. The partner's poster serves just as a reference for colors and style.